A researcher has discussed her Model Context Protocol (MCP) idea in an interest group for weeks, and members like it. No working group covers the topic, and she wonders who can formally back it.

An interest group can help frame the problem, but a working group is what sponsors the Specification Enhancement Proposal (SEP), MCP's design document for a feature or process. In her case the interest group can start a working group for the idea through the forming-a-group process, and that new working group sponsors the SEP. This is the normal path for areas that an interest group owns.

Had neither a working group nor an interest group covered the area, she would propose a new working group through the same process. A thread in `#general` on the MCP Discord can help find people to join it.